**Free Gemma, Qwen or DeepSeek on OpenRouter can't read Zoom screen shares from RTMS, right?**

Right, according to the Zoom plugin's RTMS AI integration guide in the anthropics/knowledge-work-plugins repository. The guide lists "No image support" as a limitation of the free models reached through OpenRouter (Gemma, Qwen, DeepSeek), and gives the impact as "Can't analyze screen shares."

It suggests two ways to handle this: use a paid model, or skip image analysis altogether. If your integration depends on what participants share on screen, the paid route is the one of the two that keeps that feature. The model the guide recommends for production, `google/gemini-2.5-pro` through OpenRouter, is one that it says supports vision.